**Same upgrade payload, two agents, both pinned to `"us"`: one update succeeded and the other was rejected. Why the difference?**

If the payload left out `inference_geo`, the setting that pins where inference runs, both outcomes are expected in Claude Managed Agents (beta). An update to a new model replaces the entire `model` value. An agent normally accepts that update and loses its pin, so check the one that succeeded. An agent that lists other agents with the same pin gets a 400 error instead.

Sending the pin in the update handles both cases. In Python, with `agent` as the retrieved agent:

```python
client.beta.agents.update(
    agent.id,
    version=agent.version,
    model={"id": "claude-opus-5-6", "effort": "medium", "inference_geo": "us"},
)
```

Java and PHP call the field `inferenceGeo`; C# and Go call it `InferenceGeo`.